**Q: I'm writing an internal wiki entry on Claude's feature for calling remote MCP servers. What should the "status and data handling" box say?**

The feature is the MCP connector, which connects Claude to remote Model Context Protocol servers. These are the entries for your box:

- **Release status:** beta on every model, in both the Messages API and Managed Agents. Microsoft Foundry lists it for the Messages API only.
- **Zero data retention (ZDR):** not eligible. Data is retained according to standard policy.
- **HIPAA:** not eligible.
- **Applicable endpoint:** `/v1/messages` requests that include `mcp_servers`.

For detail on what is retained, note that data exchanged with MCP servers, including tool definitions and execution results, falls under Anthropic's standard data retention policy.